Temporary 429 throttles are among the failures Claude Code retries automatically. For users signed in with a claude.ai subscription, this includes 429 throttles that don't carry the plan's quota headers. Before v2.1.199, Claude Code retried those particular throttles only for API key and Enterprise sign-ins. A gateway's spend-limit `429` is not retried, because it isn't a throttle.